**Q: Where do `API_IP`, `DNS_IP`, and `UPSTREAM` come from in the egress check script for self-hosted runners?**

These three values in `egress-check.sh`, the script that tests the runner egress rule for Claude Code's self-hosted Agent Proxy (public beta), each have their own origin:

- `API_IP` is the Anthropic API's address. Look it up on another machine.
- `DNS_IP` is the cluster's DNS service, or the VM's upstream resolver.
- `UPSTREAM` is the IPv4 address and port of an internal host that your sessions call, separated by a space.

```bash
API_IP='<api-ip>'
DNS_IP='<resolver-ip>'
UPSTREAM='<internal-upstream-ip> 443'
```

All three take IPv4 addresses. The script rejects another format with `Set <name>` and exit status 2.